**How to hand tokens to the Zoom plugin's MCP connectors and check the result**

The Zoom plugin, a partner-built plugin in Anthropic's knowledge-work-plugins repository, bundles a main Zoom MCP connector and a dedicated Zoom Docs MCP connector. Each receives its bearer token from an exported environment variable. The steps below follow the plugin's OAuth setup guide and assume that the OAuth access tokens have already been obtained.

1. Export the tokens. The first variable serves the main connector, and the second serves the Docs connector.

   ```bash
   export ZOOM_MCP_ACCESS_TOKEN="YOUR_ACCESS_TOKEN"
   export ZOOM_DOCS_MCP_ACCESS_TOKEN="YOUR_DOCS_ACCESS_TOKEN"
   ```

2. Restart Claude Code or re-enable the plugin. Either action makes the bundled MCP server restart with the token.

3. Check the main connector's tools. The client should be able to see `recordings_list`, `search_meetings`, `get_meeting_assets` and `get_recording_resource`.

4. Check the Docs server's tools. For the dedicated Docs server, `create_file_with_content` and `get_file_content` should be visible to the client.

5. Consult the live catalog if possible. Where the client exposes protocol inspection, `tools/list` is the authority on which tools the server currently offers.

6. Call a simple tool. Running something like `recordings_list` verifies that the token holds the correct MCP scopes, meaning the granular OAuth permissions that the Zoom MCP tools require.

The exported access token is short-lived. The guide puts its expiry at about 1 hour, and its refresh flow exchanges the `refresh_token` for a new `access_token` together with a replacement `refresh_token`.